Consider a person whose only memberships are in Claude Enterprise organizations, one of which has verified their email domain. No app's sign-in request can be approved by this person. The case is one example of a wider group of people who can't approve any request, so an app that receives `access_denied` on the redirect should offer them another way to log in. The restriction belongs to signing in with Claude, which is in beta.